**Q: Support seems to be phrased around Helm chart numbers. Does that leave the Claude Enterprise MCP tunnel container images unsupported, or is there a separate image minimum?**

**A:** The images are supported, and their support follows the chart version. Anthropic supports Helm chart 3.0.0 and later, along with the images of those releases: the proxy image `tunnel-gateway` and the tunnel client image `tunnel-client`.

The question to ask about an image is which release it belongs to. Its own version number is not what you compare with 3.0.0. `tunnel-gateway` `v1.0.0` and `tunnel-client` `v0.4.9` have lower numbers, yet both shipped in release 3.0.0 on December 15, 2026, which puts them inside the supported range.

Anthropic gives notice before it raises the minimum release.